**Enterprise Frontier Safeguards: two routes from bucket to workspace**

Enterprise Frontier Safeguards (EFS, in beta) connects your Google Cloud Storage bucket to a workspace by one of two routes. In the Claude Console, you select the bucket after it passes its test. With the Admin API, you attach it after it is activated. Each workspace that should use the bucket needs this step. It is irreversible: the storage destination, called External Storage in the API, can't be deleted afterward, and no other Anthropic organization can use the bucket for customer-owned storage. First confirm that your Console session, key or token belongs to the organization whose workspaces will use it.